**Q: When is the right moment to cut down a giant log file or PDF that goes into a Claude conversation?**

At ingestion, before the first request that carries it. Truncate the tool output, downscale the image and count the tokens up front, then never touch that content again. On Claude API models with preserved thinking, such as Claude Fable 5.2 or Claude Mythos 5.2, each `thinking` block is checked against the earlier conversation as you sent it, so shortening a tool result, document or image on a later request invalidates the reasoning after it.

If the context needs trimming later, use server-side context editing (tool-result clearing or thinking clearing) or server-side compaction. Those happen inside the API and do not count as edits.